A Claude Enterprise organization that uses customer-managed encryption keys (CMEK) has a limit of one key. That key, which sits in the organization's own key management service and wraps the data keys Anthropic uses for stored data, protects the organization as a whole. Claude Platform works differently, since a key there protects a workspace.